**Which chat apps can talk to a running Claude Code session?**

A data analyst, Amara, leaves long cleanup jobs running in Claude Code and would like to send follow-up instructions from a messaging app on the train. Before spending an evening on setup, she wants to know which apps work and what she must have installed.

The answer lies in Claude Code channels, MCP servers that push events such as chat messages into an open session. Telegram, Discord and iMessage are included in the research preview.

Amara installs a channel as a plugin and configures it with her own credentials; for Telegram or Discord, that means the token of a bot she creates. Each supported channel plugin requires Bun (https://bun.sh), so she needs it on the machine that runs Claude Code. Channels also require Anthropic authentication through claude.ai or a Console API key.